**Q: "Create sync request" in Zoom Virtual Agent creates something, so it takes a `write` scope like Create article does. Correct?**

It doesn't follow that pattern. In the granular OAuth scopes reference of the partner-built Zoom plugin's oauth skill (`anthropics/knowledge-work-plugins`), "Create article" uses `zva:write:km_article`, but "Create sync request" is listed with an update scope, `zva:update:km_kb:admin`. Its companion endpoint, "Get sync", uses `zva:read:km_kb:admin`.

A second difference applies too. Both Knowledge Management sync endpoints of Zoom Virtual Agent (ZVA) are listed with the `:admin` form only, whereas the article endpoints in the same group appear in both a plain and an `:admin` form.